# Worked Example: A Photosynthesis Request Through k12-lesson-plan-creation

A teacher writes, "need to teach photosynthesis tomorrow." This is what the `k12-lesson-plan-creation` skill, in Anthropic's anthropics/k12-teacher-skills repository, tells Claude to do with that message.

**Recognizing the request.** The message never says lesson plan, mini-lesson, unit plan or daily plan, which are the skill's explicit triggers. It does show implicit teacher intent, and the skill's description quotes this very phrase as an example. The teacher needs new instructional content created, which is the core signal.

**Loading first.** No grade or standard has been given. The description says to load the skill anyway, ahead of any clarifying question about grade, subject, topic, standard or timing.

**Routing.** In the silent Step 0, Claude determines the subject from the prompt and prior conversation. Photosynthesis is biology, one of the science cues alongside phenomena, NGSS Performance Expectations and OpenSciEd, so Claude reads `references/science.md`. A CCSS-M code or IM (Illustrative Mathematics) would have pointed to `references/math.md`, a CCSS-ELA code (RL/RI/RF/W/L) to `references/ela.md`, and the C3 inquiry arc or state social-studies standards to `references/social_studies.md`. Had the prompt spanned several subjects or been genuinely ambiguous, Claude would ask about it in Step 1.

**Announcing the work.** Step 1 sends the teacher any clarifying questions together with a question called the draft offer. After the draft offer is answered, Claude states its next moves in one or two sentences, as in the skill's sample: "I'll look up the standard and pull supporting ideas from curriculum lessons, then build your lesson plan, student materials, and observation template." If a task-list or to-do tool is available, Claude also lists the skill's steps there so the teacher can watch them check off.